**Q: A marketplace I use shipped a new release of a plugin. How do I pull it into Claude Code, and will my open session pick it up?**

Run `claude plugin update <plugin> [options]` from your shell:

```bash
claude plugin update formatter@my-marketplace
```

Claude Code prints `Checking for updates for plugin "formatter@my-marketplace"…` and then the result, moving the plugin to the latest version its marketplace offers.

An open session doesn't switch over on its own. The new version loads in your next session, or after you run `/reload-plugins` inside the running one. A bare plugin name works too, but if installed plugins from different marketplaces share that name, the update is refused and the qualified commands are listed instead.